**Q: My MCP tool takes a region and an API key. Can I expose both as headers?**

Expose the region if it helps routing, but leave the API key out. Under SEP-2243, the Model Context Protocol proposal for Streamable HTTP headers (created 2026-02-04, now Final), the `x-mcp-header` annotation on a property in a tool's JSON Schema mirrors that parameter into an HTTP header. Those values become visible to network intermediaries, including load balancers, proxies and logging systems.

For that reason, server developers SHOULD NOT put `x-mcp-header` on sensitive parameters: passwords, API keys, tokens or personally identifiable information (PII). They also SHOULD document which parameters are exposed as headers, so list the region parameter in your server's documentation.